**`<SourceLocation>` in a Claude for M365 manifest**

`<SourceLocation>` is the manifest element holding the URL that Office opens for the add-in. To load Claude for M365, Office reads the manifest, finds this URL, and opens it in an embedded browser. The browser then assigns storage by the page's address: its scheme, host, and port. The add-in's ID, version, and display name never enter that lookup, which makes a manifest closer to a bookmark than to a container.